**My catch block for Claude API failures matches on words in the exception message. It feels brittle. Is there a typed alternative in Java?**

Use `.errorType()` on `AnthropicServiceException`, one of the Claude Java SDK's typed exceptions in `com.anthropic.errors`. The method exists for programmatic error classification and returns `Optional<ErrorType>`. Its values include `RATE_LIMIT_ERROR` and `OVERLOADED_ERROR`, among others, so your code can work from the error type rather than from message text.

```java
try {
    client.messages().create(params);
} catch (AnthropicServiceException e) {
    e.errorType().ifPresent(type ->
        System.out.println("Error type: " + type)
    );
}
```

Since the return value is an Optional, read it with `.ifPresent(...)` as shown, and put your logging or handling logic inside the lambda.